A podcast-hosting company built its own deployment pipeline years ago: it reads files from the repository and pushes them wherever they belong. Nothing there runs on Terraform. A new hire suggests adopting Terraform just to keep Claude's Slack settings as code.

For this company the better route is the Claude Tag API itself. A team that runs its own pipeline should sync Claude's settings from version control through that API.

Terraform fits a different team: one whose other configuration already lives in Terraform, and which wants to read a plan before Claude's settings change in Slack. That team uses the `anthropic_beta_claude_tag_*` resources in Anthropic's Terraform provider, which make the Claude Tag API calls for it. Either route depends on the same API, which is in beta and limited to Claude Enterprise organizations.